Claude Opus 5.6 needs fewer beta headers than older integrations send, so migration includes a cleanup. Code written for Claude Opus 4.1 should lose `output-128k-2025-02-19` and `token-efficient-tools-2025-02-19`, while code written for Claude Opus 4.5 should lose `effort-2025-11-24`. In both cases `interleaved-thinking-2025-05-14` goes too. When nothing in a request relies on a beta anymore, switch that call to the standard Messages method of the SDK.